`Anthropic::AWSClient.new` in Ruby and `new Anthropic\Aws\Client` in PHP construct clients for Claude Platform on AWS, and both accept the AWS region and Claude workspace ID as named arguments. The arguments can be dropped when `AWS_REGION` and `ANTHROPIC_AWS_WORKSPACE_ID` are set in the environment.

```ruby
Anthropic::AWSClient.new(aws_region: "...", workspace_id: "...")
```

```php
new Anthropic\Aws\Client(awsRegion: '...', workspaceId: '...')
```